**Vault files: container only**

A vault file applied with the Anthropic CLI's `ant apply` (2.18.0 or later) creates and renames a Claude Managed Agents vault, and it holds only `display_name` plus optional `metadata`. Credentials go in separately through `ant beta:vaults:credentials create` or an SDK, and `ant apply` never reads or diffs them. Take care with `--prune`: removing a vault that way archives it, and archiving purges its secrets.

```yaml
# vaults/team.yaml
display_name: Team
```